# Glossary: the blocks and events that carry a custom tool call

Custom tools, meaning tools that a developer defines, are available on every Claude model. The names below belong to two different APIs and are not interchangeable.

**`tools` (Messages API).** The top-level request parameter that holds tool definitions. A user-defined entry has a `name`, a `description` and an `input_schema`.

**`tool_use` block (Messages API).** The part of Claude's response that requests a call, for example:

```json
{
  "type": "tool_use",
  "id": "toolu_01A09q90qw90lq917835lq9",
  "name": "get_weather",
  "input": { "location": "San Francisco, CA" }
}
```

**`tool_result` block (Messages API).** The container for your tool's output. It travels in the next request, so the call and its result never share one request and response.

**Leading `text` block (Messages API).** Commentary that may precede the call when `tool_choice`, the parameter governing tool calls, is `auto`. Claude Opus 5.6, for example, might say that it will check the weather. The phrasing and approach differ between replies, so handle it like other assistant-generated text and parse nothing from its format. A system prompt, or `<examples>` in a prompt, can guide what it says and how.

**`type` `"custom"` (Managed Agents).** The declaration that marks a custom tool. It is made on the agent.

**`agent.custom_tool_use` (Managed Agents).** The event through which the agent's call reaches your application.

**`user.custom_tool_result` (Managed Agents).** The event that your application sends in reply to an allowed call.